Task budgets address the size of a whole turn: a task budget is a target that Claude is given for the turn. This matters with interleaved thinking, where a model such as Claude Opus 5.5 reasons between tool calls and one turn spans several Messages API requests. The `max_tokens` parameter can't bound such a loop, since it limits each request by itself. A task budget is the tool for steering the total, and it works as a target for Claude.